**Recipe: pulling invoice tables out of PDFs into an Excel workbook with Claude**

This recipe uses the Claude API's code execution tool, which lets Claude run Bash commands and write code in a sandboxed container.

**Ingredients already in the container.** For reading and producing PDFs, the sandbox ships with pypdf, pdfplumber, pypdfium2, pdf2image, pdfkit, tabula-py, reportlab[pycairo] and Img2pdf. For other file formats it has openpyxl, xlsxwriter, xlrd, python-docx, python-pptx, pyarrow and pillow.

**Step 1: name installed libraries.** Ask for extraction with pdfplumber or tabula-py and for the workbook to be written with openpyxl or xlsxwriter. A request for a package outside the pre-installed set can't be met, because the container has no internet access and Claude cannot download or install anything at runtime. A hosted extraction service is also out of reach, since outbound network requests are not allowed.

**Step 2: have the workbook copied to the capture directory.** Every Bash call gets a new, empty directory called `$OUTPUT_DIR`. Prompt Claude to copy the result there and list the directory in one command:

```bash
python /tmp/extract.py && cp /tmp/invoices.xlsx "$OUTPUT_DIR/" && ls "$OUTPUT_DIR"
```

**Step 3: check the command.** In the `bash_code_execution_result`, a `return_code` of 0 means that it worked, and the listing appears in `stdout`. A non-zero code means failure, with the error messages in `stderr`.

**Step 4: collect the file.** The result's `content` list gains one entry for each file left at the top level of `$OUTPUT_DIR`. Take the entry's `file_id` and retrieve the workbook with the Files API. A workbook that was saved only under `/tmp` stays in the container and produces no entry.